**Q: I assume the trend analysis in Anthropic's portfolio-monitoring skill only kicks in when I supply more than one period. Correct?**

Correct. In the portfolio-monitoring skill of the valuation-reviewer plugin in anthropics/financial-services, the fourth step, trend analysis, is conditional on multiple periods being provided. When they are, the skill has Claude do three things. It charts key metrics over time, naming revenue, EBITDA and cash. It identifies trends and characterizes them as accelerating, decelerating or stable. It also compares the company's performance against the underwriting case, meaning the projections on which the investment was underwritten.